**Interleaved thinking on Claude Sonnet 5.5 (Claude API)**

Interleaved thinking is reasoning that Claude Sonnet 5.5 does between tool calls, after it reads tool results. It comes with adaptive thinking (`thinking={"type": "adaptive"}`) and needs no beta header. The model may or may not think again after a given tool result, so any assistant turn can contain thinking blocks. Code should check for them in every response and pass all earlier blocks back unchanged. In the Python SDK:

```python
thinking_blocks = [b for b in response.content if b.type == "thinking"]
text_blocks = [b for b in response.content if b.type == "text"]
messages.append({"role": "assistant", "content": response.content})
```